# Troubleshooting entry: OIDC configuration errors in Claude Desktop on 3P

These two errors appear when Claude Desktop on third-party (3P) uses single sign-on with an LLM gateway and the OpenID Connect (OIDC) settings are wrong.

## `This server isn’t set up for sign-in`

**Symptom.** The sign-in page shows this text, and `main.log` in the logs directory contains `gateway SSO: server does not advertise device_authorization_endpoint`.

**What happened.** The app failed to read the `inferenceGatewayOidc` value, so it tried the gateway as the sign-in server instead.

**Likely cause.** In almost every case the value is either absent or isn't valid JSON. One way this happens is that someone wrote the settings as separate dotted keys, when they belong in a single `inferenceGatewayOidc` value.

**Fix.** Export the configuration again from the in-app configuration window, or copy the `.mobileconfig` example provided for the single sign-on configuration keys.

## `OIDC discovery failed (HTTP 404)` or `(HTTP 405)`

**Cause.** The `issuer` value is something other than the issuer base URL. The usual mistake is pasting the identity provider's metadata URI, which ends in `/.well-known/openid-configuration`. That doubles the path.

**Fix.** Delete the suffix. For Okta, the change to `issuer` looks like this:

```text
Wrong:   https://YOUR_ORG.okta.com/.well-known/openid-configuration
Correct: https://YOUR_ORG.okta.com
```

With another identity provider, use that provider's equivalent base URL.